**Admin-consented API permission for a Claude connector's OAuth client**

An admin-consented API permission is what the OAuth client needs when a Claude connector's MCP server is protected by Microsoft Entra ID and the client and the API are separate app registrations. The permission has to be for the scope that the API exposes. Confirming it is the last step in fixing Entra's `AADSTS9010010` error, after the MCP server URL has been added to the API registration as an Application ID URI.